Marta maintains a logistics backend in TypeScript, and her team already exports traces for every database query and outgoing request. The calls to Anthropic were the gap, so she wrapped each one in hand-written timing code to make it show up next to everything else.

The google-cloud-sdk package in Anthropic's TypeScript SDK repository (anthropics/anthropic-sdk-typescript) covers this need. Version 0.1.0, released on 2026-10-14, added native client support for OpenTelemetry tracing. The behavior depends on one condition: the app must register a global tracer provider, the OpenTelemetry component that spans are created with. If Marta's app registers one, the SDK creates spans with it once she upgrades, and those spans are exported with the rest of her app's traces. That continues unless tracing is disabled, either by passing `openTelemetry: false` to the client or by setting `ANTHROPIC_OPEN_TELEMETRY=false`.